**What the add-in is allowed to do in AWS**

The owner of a retailer's AWS account is asked to let an Office assistant in. Before he agrees, he wants the exact list of actions that it gains and the resources that it can touch.

In the Bedrock setup for the Claude Office add-in, run by Anthropic's claude-for-msft-365-install plugin, those permissions are a policy named `BedrockInvoke`, attached to the `ClaudeBedrockAccess` role. It allows two actions, `bedrock:InvokeModel` and `bedrock:InvokeModelWithResponseStream`, on two resource patterns:

```bash
aws iam put-role-policy --role-name ClaudeBedrockAccess \
  --policy-name BedrockInvoke \
  --policy-document '{
    "Version": "2012-10-17",
    "Statement": [{
      "Effect": "Allow",
      "Action": ["bedrock:InvokeModel", "bedrock:InvokeModelWithResponseStream"],
      "Resource": [
        "arn:aws:bedrock:*::foundation-model/anthropic.*",
        "arn:aws:bedrock:*:'"${ACCOUNT}"':inference-profile/us.anthropic.*"
      ]
    }]
  }'
```

The first pattern matches foundation models whose IDs begin with `anthropic.`. The second matches inference profiles in his own account that begin with `us.anthropic.`. `ACCOUNT` is the AWS account ID, read with `aws sts get-caller-identity --query Account --output text`.